# True or false: five assumptions about signing in with Claude

The statements below sound plausible for signing in with Claude, a beta feature of Claude Platform whose parameters and behavior can still change. The discovery document mentioned here is the configuration that the service publishes for apps.

**"Adding `prompt=login` forces the person to sign in to Claude again."** False. Neither `prompt=login` nor `max_age` triggers a new sign-in. An app that cares about recency reads the `auth_time` claim, which says when the person last signed in.

**"Pushed authorization requests are unavailable, because `request_uri_parameter_supported` is `false`."** False. That value means `auth.claude.com` won't retrieve an authorization request from a URL that you host. A pushed authorization request (PAR), in which the parameters travel in a request body to the PAR endpoint, works. The endpoint returns a `request_uri`, and the app places it in the authorization URL. The parameter is sent only after such a push.

**"One app signs in people with both `ES256` and `RS256` ID tokens as a matter of course."** False. Both appear under `id_token_signing_alg_values_supported`, but each app uses one of them for its ID tokens, the tokens that identify the person.

**"An app can end up with a `public` subject identifier."** False. Although `subject_types_supported` contains `public` alongside `pairwise`, the `sub` claim an app receives is always pairwise.

**"A sign-in request should omit `connection_type`."** True. Sign-in has no use for `connection_type`, `connection_auth_target`, or `user_profile_id`, so all three stay out of the request.